# Code review: a remote GitHub entry for Claude Desktop on third-party inference

An admin submitted this `managedMcpServers` entry for the remote GitHub connector, which connects Claude Desktop to the copy of github-mcp-server that GitHub hosts:

```json
{
  "name": "GitHub",
  "url": "https://api.githubcopilot.com/mcp/",
  "transport": "http",
  "headers": {"Authorization": "Bearer SHARED_TEAM_PAT"}
}
```

**The token is in the wrong place.** The `headers` object is for values that aren't secret. A personal access token should be delivered by a headers helper, an executable named in `headersHelper`.

**One token serves the whole team.** When users share a token, every session acts as that single identity. The helper should fetch a per-user fine-grained token from the organization's secrets manager.

The corrected entry:

```json
{
  "name": "GitHub",
  "url": "https://api.githubcopilot.com/mcp/",
  "transport": "http",
  "headersHelper": "/opt/org/bin/github-token"
}
```

The executable prints this to stdout, with the user's real token replacing `GITHUB_PAT`:

```json
{"Authorization": "Bearer GITHUB_PAT"}
```

That token then travels only in request headers from the user's device to GitHub's endpoint. Before approving, compare the endpoint URL, the supported authentication methods and the token scopes that your tools need against GitHub's github-mcp-server documentation, which is authoritative for the hosted server.

**An alternative to consider.** If issuing and distributing tokens is unwanted work, the local connector offers the same family of GitHub tools without it. That server ships inside the app and runs on the device. Users authenticate with OAuth device flow (token stored encrypted on the device) or, in Claude Desktop 20.10192.0 or later, with their GitHub CLI sign-in (token kept by GitHub CLI).